**I see `client.beta.messages.create` in Python code for cache diagnostics. Is the feature still in beta, and where can I use it?**

Cache diagnostics has stable status, even though Python SDK examples call it through `client.beta.messages.create` and `client.beta.messages.stream`. The feature, which compares two consecutive requests and reports where the prompt prefix diverged so that you can explain a prompt cache miss, is supported on two platforms:

- the Claude API, where it is stable
- Claude Models on Google Cloud (Anthropic managed), where it is also stable

To use it, include the `diagnostics` object in each request and pass the previous response's `id` as `previous_message_id`.